**Q: Could someone show the Python for a Claude agent loop that copes with several tool requests arriving at once? I get the idea but keep tangling the bookkeeping.**

Collect first, then send. On each pass, start an empty list, run every `tool_use` block (Claude's tool request), and store one `tool_result` per call. Append the assistant turn and one user message with the list, then call the API again. Using the Anthropic Python SDK with your own `run_tool` function:

```python
while response.stop_reason == "tool_use":
    tool_results = []
    for block in response.content:
        if block.type == "tool_use":
            result = run_tool(block.name, block.input)
            tool_results.append({
                "type": "tool_result",
                "tool_use_id": block.id,
                "content": json.dumps(result),
            })

    messages.append({"role": "assistant", "content": response.content})
    messages.append({"role": "user", "content": tool_results})

    response = client.messages.create(
        model="claude-opus-5-6",
        max_tokens=1024,
        tools=tools,
        messages=messages,
    )
```